Twenty is the ceiling on how many existing agents can be offered to a dynamic workflow in Claude Managed Agents (beta), the program an agent writes to run many agents in phases. A developer who has already written roster entries in `subagents.predefined_agents` knows the format, because the entry forms match. The run ignores the roster itself, so the agents must be named in a list of their own inside the `multiagent_20261001` block (unavailable on Amazon Bedrock). That list is `workflows.predefined_agents`:

```text
workflows: {"type": "enabled", "predefined_agents": [...]}
```